**Our finance lead needs to handle billing for our Claude Enterprise org. I assumed that means promoting her to Owner. Is there another way?**

You don't have to make her an Owner. Custom roles on Claude Enterprise plans can grant admin permissions, which open up specific administrative areas, such as billing or privacy, without the Owner role. You set them on the Permissions tab of the role editor, under Organization settings > Roles. Give a role the Billing permission, then assign that role to a group she belongs to.

One condition matters: admin permissions take effect only for members whose role is set to "Custom." If she has the User, Admin, Owner, or Primary Owner role, she keeps the access that built-in role grants, and the custom role's admin permissions don't apply to her.